# Decision guide: does this Claude Code tool refusal need you?

Several Claude Code tool refusals tell Claude what to do next, so they often need nothing from you. Three of the four below concern artifacts, which Claude publishes from a file with the Artifact tool. The fourth comes from WebFetch, the tool that fetches URLs.

| Message begins with | When you can leave it | When to act, and how |
| :- | :- | :- |
| `Not published: that file is on a network share` | You don't need that exact file, since Claude is told to publish one from the session's own folders | To publish that exact file, copy it to a folder on a local disk and ask again |
| `Reading a local file from outside this session's connected folders, or through a link` (Cowork session on your machine in the Claude Desktop app) | Usually, because Claude is told to use a plain file inside the connected folders | For that exact file, copy it into a connected folder as a regular file, not a symlink, and ask again |
| `Not published: Claude sent the same content again` or `Not published: Claude sent its changes again over the same file` | Claude goes on to publish | Claude stopped without publishing, so ask it to take the step that the line's ending names |
| `WebFetch cannot fetch localhost or other hostnames without a dot` | Usually, because the message points Claude at `curl` | The route to local and intranet servers is `curl` through the Bash tool |

The two messages in the third row appear as a red line under an Artifact call when Claude Code stops a repeated publish after a newer version of the artifact turned an earlier one away. The artifact stays as it was, and the file Claude publishes from isn't written to.